**Claude as a pair programmer**

Claude, from Anthropic, can be an extremely helpful "pair programmer," meaning a partner who works on code alongside a developer. Python is the programming language that Claude is best at. Its knowledge is not limited to Python, however: Claude knows how to code in all major programming languages.